**Typing a multiline agent definition directly into a script**

An agent definition with a system prompt and a tool list spans several lines, and it can live inline in a shell script. The `ant` CLI for the Claude API reads such YAML from stdin, and a heredoc delivers it there conveniently. To stop variables in the text from being expanded, quote the delimiter, writing `<<'YAML'`. The command uses the beta agents resource.

```bash
ant beta:agents create <<'YAML'
name: Coding Assistant
model: claude-opus-5-6
system: |
  You review code and explain each suggestion.
tools:
  - type: agent_toolset_20260401
YAML
```